**The `webhook-id` header on MCP control envelopes**

On a control envelope, `webhook-id` takes the form `msg_<type>_<random>` and identifies that one message, which lets receivers deduplicate retries. Control envelopes are the non-event bodies (`gap`, `terminated`, `verification`) that a server POSTs to a webhook callback URL in the Model Context Protocol Events extension (SEP-3415, created 2026-10-05, Final). They are signed, and their headers match those of event deliveries: the Standard Webhooks headers (`webhook-id`, `webhook-timestamp`, `webhook-signature`) plus `X-MCP-Subscription-Id`, which carries the subscription `id`.